Claude Cowork was Cyera's choice after the cybersecurity company weighed two other routes. Its team considered building a wrapper around Claude Code, an app it would maintain and push to laptops, and it surveyed open-source projects appearing around agentic AI. Everything required an engineer at the keyboard, and at the time little else was built for business users. "We knew we wanted a general-purpose agentic tool so that people could solve their own workflows," said VP of AI Steve Klementowski. Cowork put that capability into an approachable interface.